Before writing any code, Aiko wants to sketch on a whiteboard how her library's Claude assistant will check whether a book is on the shelf. She has drawn one arrow in and one arrow out, and the catalog lookup fits nowhere.

The feature she needs is tool use, Claude's structured way of requesting and receiving outside data. It follows a back-and-forth pattern of four steps between the application and Claude:

1. Initial request: her app sends the question plus instructions on how to get extra data from external sources.
2. Tool request: Claude decides it needs more information and asks for specific details.
3. Data retrieval: her server runs code to fetch that information from external APIs or databases, here the catalog.
4. Final response: her app sends the data back, and Claude answers using both the original question and the fresh data.